**Changing the role on an invite that's already out**

*Invited a contractor to Claude Enterprise as `user`, should have been `managed`. She hasn't accepted. How do I edit the invite?*

You replace it. To change the role or the email address on a pending invitation, withdraw it with `DELETE /v1/organizations/invites/{invite_id}`, then create a new one with `POST /v1/organizations/invites`, which sends a fresh invitation email. Both Admin API calls need the `write:members` scope, and inviting someone as `managed` also needs `write:rbac_groups`. Check the status before you withdraw: only an invite that reads `pending` can be withdrawn, so an `accepted` or `expired` one cannot. If she accepts before you get to it, she is a member, and you change her role on the member instead.